# Pairing session: a regression test that keeps stalling

Two engineers look at a background job that drives an inventory application and a spreadsheet program with Claude Opus 5.5 on the Claude API, using the `computer_toolset_20260801` computer use toolset.

**Ines:** It clicked beside the Export button, then opened a menu nobody asked for.

**Tobias:** Those are two distinct known limits. With computer use, Opus 5.5 might get coordinates wrong or hallucinate them. It might also choose the wrong tool or do something unexpected. Our setup makes the second likelier, since reliability can drop in niche applications or with several applications at once. The prompt needs more care for a task this complex.

**Ines:** I can't tell what it intended. The responses show no reasoning.

**Tobias:** Models that support the toolset leave thinking text out unless you ask. Add `display: "summarized"` to the thinking configuration and we can read a summary.

**Ines:** The stock list also ignores scrolling.

**Tobias:** Where the scroll action has no effect, a key such as Page Down can help. For the spreadsheet step, have it select individual cells with `left_mouse_down` and `left_mouse_up` plus modifier keys. Expect retries on complex operations.

**Ines:** A person would finish this faster.

**Tobias:** Possibly. Latency might be too slow next to a human at the keyboard, which is why the tool fits jobs like ours: automated software testing in a trusted environment, with nobody waiting. Background information gathering fits as well.

**Ines:** Could we skip checking the output once it passes?

**Tobias:** No. Its actions and logs always need review and verification. Anything that demands perfect precision or touches sensitive user information requires human oversight.